**Is it really happening every day?**

An accountant tells Marcus, the lone IT person at a small practice, that Excel "freezes all the time" when she uses Claude for M365, the Claude add-in that works inside Office apps. Marcus was about to ask her to keep a paper tally for a week.

Her Windows PC already keeps that history. Reliability Monitor shows a daily timeline of app crashes and hangs. For a Claude for M365 investigation it answers two questions: whether the problem happened, and how often it repeats.

Marcus first gets the time of a recent freeze from the accountant. Then he presses Windows+R on her machine and runs `perfmon /rel`. He looks at that day to confirm the problem, then at earlier days to see how often it has come back. This record exists on Windows only.